**Decision guide: which kind of wrap-up does a build get?**

Before it writes anything, the `wrap-up` skill in Anthropic's launch-your-agent repository has Claude work out the state of the founder's Claude Managed Agent build. Four questions decide what happens.

**Does `./my-agent/` exist?** This folder is produced by the `/launch-your-agent` skill. If it is absent, Claude reports that, stops, and sends the founder to `/launch-your-agent`. If it is present, Claude reads `build-sheet.json`, `IDS.env`, `NEXT-DIRECTIONS.md`, `outcome.md`, the `evals/` folder and the existing `agent-overview.html`.

**Does `my-agent/.env` hold a key?** The `ANTHROPIC_API_KEY` is optional. With a key, Claude is to `source` the file and pull fresh state from the API:

| Object | Fields refreshed |
|---|---|
| Each session | `status`, `outcome_evaluations[]` |
| The deployment | `status`, `schedule.upcoming_runs_at` |
| Usage | the latest `usage` |

Responses are parsed with python using `strict=False`, and never with jq. With no key, the wrap-up continues in describe-only mode, and Claude says in one sentence that live status needs the key in `.env`.

**Is a session still `running`?** Claude does not choose on the founder's behalf. It states that the session is in progress and uses the AskUserQuestion tool to ask whether to wait for it or to wrap with what is done.

**Has anything been launched at all?** When nothing has, the skill wraps the plan only. The remaining steps of the wrap-up still apply, but the status shown is "○ Planned".